**A reviewer flagged the line where we insert the current time into our Claude system prompt. Why does a cost review care about one timestamp?**

When you profile a Claude API application's spend from its code, one of the checks covers the prefix, meaning the system prompt and the tool schemas. That check asks two things. The first is size: how large the system prompt and the tool schemas are. The second is stability: whether anything dynamic, such as a timestamp or a request ID, is interpolated into them.

Your time-of-day line is a dynamic value of that kind, so it belongs in the profile however short it is. Look through the tool schemas for the same pattern, since the check applies to them as well as to the system prompt.